`WorktreeCreate` hooks gained support on Linux SSH hosts in Claude Desktop v18.57950.1 (2026-12-08), as a third-party (3P) change. With the Worktree option on, a new session works in the hook's folder. The support was on for Bedrock, Vertex AI, Foundry and most gateways without the Admin Console, so administrators were told to check their hosts' hooks. Adding `EnterWorktree` to `disabledBuiltinTools` turns it off.